No entry appears on the Compliance API activity feed when a Claude Enterprise organization checks a zipped plugin marketplace, and the result cannot be looked up later. A caller that wants to keep the outcome has to save the response when it arrives, because the response is a report rather than a stored object. That response type is `BetaPluginMarketplaceValidationReport`, and the Plugins API endpoint returning it is Validate Plugin Marketplace Archive.